**Review comments on a cost-control proposal for Claude Managed Agents**

> *Proposal:* Run the internal reporting agent and the public ticket-reading agent with one API key that has access to both teams' workspaces. Set `max_list_cost.amount` to `"20"` on the reporting deployment for a $20 total limit. Add budgets to ticket sessions later if costs grow. The caps will limit any damage.

**Unit.** In Claude Managed Agents (beta), this field is a whole number of US cents written as a string. `"20"` means $0.20, and twenty dollars is `"2000"`. The field is `maxListCost.amount` in Java and PHP, and `MaxListCost.Amount` in C# and Go.

**Scope.** A deployment budget is not a running total. The same cap applies to each session that the deployment starts, measured at public list prices.

**Precision.** Reaching the cap pauses the session and each of its threads, but requests in progress can complete and their tool calls still run. Expect that spend can land above the figure.

**Timing.** "Later" will not work for existing sessions, because a budget cannot be added to a session created without one. Set it at creation. A cap can be changed or removed, but removal rules out setting a new one on that session.

**Damage.** A budget limits spending only. Until the cap is reached, it places no limit on what the agent does.

**Shared key.** A workload with access to several workspaces can act in any of them. These two workloads have different trust levels, so give each a single workspace, through a Workload Identity Federation rule enabled only there where possible, or otherwise an API key scoped to that workspace. On Claude Models on Google Cloud (Anthropic managed), an IAM role covers every workspace in the project, so use separate Google Cloud projects.